A coding mentor notices that his trainee rushes through every prompt of a guided feature workflow to reach the code sooner. Anthropic's Feature Development Plugin lists five best practices for its seven-phase `/feature-dev` command that apply here. Complex features should get the full workflow, because the 7 phases ensure thorough planning. The clarifying questions in Phase 3 deserve thoughtful answers, since that phase prevents future confusion. The architecture in Phase 4 should be chosen deliberately, as the options are offered for a reason. Code review in Phase 6 should not be skipped, because it catches issues before they reach production. Finally, Phase 2 identifies key files, and the trainee should read them to understand the context.